**Using a secret reference with the self-hosted Agent Proxy**

A secret reference lets Claude Code's self-hosted Agent Proxy hold a credential's value while claude.ai holds only an id. Setting one up has three parts:

1. Store the value on the proxy's side.
2. Add an entry for it to the proxy's secrets file.
3. Enter the entry's id on claude.ai in place of the value.

On a VM, write each `file:` value (one the proxy reads from a file) on the proxy's machine, working in your own terminal. A cloud secret manager that the proxy reads is another place to keep a value.